A Java team at a hotel chain is moving two features to Claude Sonnet 5.6: a guest-review tagger that never used thinking, and a staffing advisor that did. They need a starting point for how hard the model should work on each.

The setting is effort, sent as `output_config.effort`. Java and PHP spell it `outputConfig.effort`, and C# and Go spell it `OutputConfig.Effort`. The advisor starts at `medium`, the default. The tagger starts at `low`, the suggested level for code that ran without thinking:

```json
{"output_config": {"effort": "low"}}
```

These are first guesses. An effort level on Claude Sonnet 5.6 might not produce the same amount of thinking as on other models, so the team should run real reviews and real staffing questions at several levels and compare quality and cost.